What a Zoom Meeting SDK app on Windows ends up with tells you which kind of recording it used. Direct access to raw frames comes from raw recording. A recording held in Zoom's cloud storage comes from cloud recording. MP4 files sitting on the local disk come from local recording. This three-way distinction is drawn by the Meeting SDK Windows guide in the partner-built Zoom plugin for Claude, found in the anthropics/knowledge-work-plugins repository.